Should the repository URL go on the agent or on the session? In Claude Managed Agents it goes on the session. The agent is created first with its model, system prompt and tools, and the GitHub repo is attached when the session starts, as a `github_repository` object in the `resources` array.

```bash
curl -X POST https://api.anthropic.com/v1/sessions \
  -H "Content-Type: application/json" \
  -H "x-api-key: $ANTHROPIC_API_KEY" \
  -H "anthropic-version: 2026-10-21" \
  -H "anthropic-beta: managed-agents-2026-04-01" \
  -d '{
    "agent": { "type": "agent", "id": "agent_abc123", "version": 1 },
    "environment_id": "env_abc123",
    "async_tools": { "type": "enabled" },
    "resources": [
      {
        "type": "github_repository",
        "url": "https://github.com/owner/repo",
        "mount_path": "/workspace/repo",
        "authorization_token": "ghp_...",
        "checkout": { "type": "branch", "name": "feature-branch" }
      }
    ]
  }'
```

This cURL request uses the `managed-agents-2026-04-01` beta header.